**Q: For a custom tool on my Terraform-managed Bedrock agent, I figured the description is just a note for my teammates and the input schema is a nested Terraform object. Have I got that right?**

Both assumptions are off. In the Anthropic Terraform provider's `anthropic_beta_bedrock_agent` resource, a Managed Agents agent on Amazon Bedrock, `tools.custom.description` is a string describing what the tool does, and it is shown to the agent to help it decide when to use the tool.

`tools.custom.input_schema` is also a string. It holds the JSON Schema that defines the tool's expected input parameters, so the schema goes in as text:

```terraform
tools = [{
  custom = {
    name         = "orders_lookup"
    description  = "Looks up an order."
    input_schema = "{\"type\": \"object\"}"
  }
}]
```